**Why a custom tool's description matters under the `auto` policy**

Permission policies in Claude Managed Agents (beta) decide which tool calls can run. A custom tool, which your application executes, has no toolset-level setting: its policy is a `permission_policy` field inside the tool's own definition.

Under `auto`, the server determines whether to allow a call, deny it, or ask you. For a custom tool it relies on the name and description, so the description should spell out what the tool changes. Compare two candidates:

- "Handles tickets."
- "Add an internal note to one support ticket and return the note ID."

The first leaves the effect unstated. The second gives the action, its target, its extent (one ticket), and the return value. In the Python SDK, the complete definition looks like this:

```python
note_tool = {
    "type": "custom",
    "name": "add_ticket_note",
    "description": "Add an internal note to one support ticket and return the note ID.",
    "input_schema": {
        "type": "object",
        "properties": {
            "ticket_id": {"type": "string", "description": "The ticket ID"},
            "note": {"type": "string", "description": "The text of the note"},
        },
        "required": ["ticket_id", "note"],
    },
    "permission_policy": {"type": "auto"},
}

agent = client.beta.agents.create(
    name="Support Agent",
    model="claude-opus-5-6",
    tools=[note_tool],
)
```

When the server reaches no determination, the call evaluates to `ask` and waits for you, the same outcome that `always_ask` produces for every call. Each call to this tool is reported as an `agent.custom_tool_use` event, while agent toolset and MCP calls use `agent.tool_use` and `agent.mcp_tool_use`. Confirm that your application checks each call's outcome before you enable the policy, or it can run denied and pending calls.